**Where the Java MCP weather server gets its data**

Forecasts and alerts in the Java Model Context Protocol (MCP) weather tutorial come from the National Weather Service API at `https://api.weather.gov`. Requests go out with an `Accept` header of `application/geo+json` and a `User-Agent` of `WeatherApiClient/1.0 (your@email.com)`, both set as defaults:

```java
RestClient.builder()
    .baseUrl("https://api.weather.gov")
    .defaultHeader("Accept", "application/geo+json")
    .defaultHeader("User-Agent", "WeatherApiClient/1.0 (your@email.com)")
    .build();
```

The object this builder chain produces is the `RestClient` that the `WeatherService` class stores in its `restClient` field.